**Failures per minute** on the Claude Enterprise Inference hooks settings page includes every failure, even network and DNS errors that never trip the circuit breaker (the mechanism that stops enforcement after sustained failures of your AI security server). A high figure can therefore sit beside an empty **Circuit breaker tripped** field. A zero needs caution too. The endpoint health panel is best-effort, and when Anthropic can't read the counters it displays zero failures and no errors, which doesn't prove that the server is healthy.